**Why a subagent still cannot reach a newly allowed host**

After a developer widens the allow list on an idle multiagent session, a subagent with its own narrower list may still be unable to reach the added site. In Claude Managed Agents (beta), every thread does pick up updated web domain lists starting with its next turn. The subagent's own `allowed_domains` or `blocked_domains`, however, keeps the content its definition had at session creation, and that list is still enforced. This applies to agents listed in `predefined_agents` of `subagents`.